**Is `VOYAGE_API_KEY` mandatory, or just a habit? I use both Python and curl against Voyage AI.**

It is a convenience, and a useful one in your setup because one export serves both tools:

```bash
export VOYAGE_API_KEY="<your model API key>"
```

In Python, the `voyageai` client picks up that variable automatically when you construct it without arguments. In cURL, you reference it yourself, as in `-H "Authorization: Bearer $VOYAGE_API_KEY"`.

Python also lets you skip the variable and hand the key to the constructor:

```python
import voyageai

vo = voyageai.Client()  # reads VOYAGE_API_KEY
vo = voyageai.Client(api_key="<your model API key>")  # explicit alternative
```

The value in both cases is the model API key that you created in MongoDB Atlas. Atlas keys need version 0.3.7 or later of the `voyageai` package.